Wei's older Model Context Protocol (MCP) server remembers what a client said it could do at the start of a conversation and reuses that answer for all later calls. He is now moving the server to protocol version 2026-07-28.

That cache has to go. In MCP 2026-07-28, a client declares its capabilities on each request instead of once at initialization. They travel in the required key `"io.modelcontextprotocol/clientCapabilities"` inside the request's `_meta` (metadata) field, and they describe that specific request. Servers MUST NOT infer capabilities from prior requests.

```json
{
  "_meta": {
    "io.modelcontextprotocol/protocolVersion": "2026-07-28",
    "io.modelcontextprotocol/clientCapabilities": {}
  }
}
```

An empty object, as shown, means the client supports no optional capabilities. Wei rewrites his handlers to read the key from the request in hand and to treat `{}` that way, even if the same client declared more a moment earlier.